**Plateau, as the `/claude-api hillclimb` workflow defines it**

A plateau is the point at which an eval hillclimb on a Claude app (repeated rounds of changing the app and re-scoring it on a fixed eval) stops producing real gains. It is declared only when the target metric has improved by less than a threshold, delta, for K consecutive rounds, with K >= 3. Two flat rounds are too few. Delta must sit above the noise floor measured for that eval, meaning the score variation that appears with nothing changed, because a threshold finer than the eval can resolve never fires honestly.